A solo developer maintains a podcast show-notes generator on the Claude API. She wants cheaper runs but hasn't agreed to spend money on test calls, and she has no test set for judging whether notes stay good at lower `effort`.

The `/claude-api cost-optimize` workflow still gives her usable output. A change stays a proposal in two cases: when the user has not approved measurement runs, or when a tradeoff lever still needs an eval. Tradeoff levers are the techniques that exchange cost for intelligence: budgets, effort, model choice and multi-model architectures.

Each proposal carries its expected savings and its published quality cost, so she can see the likely gain and the likely price. Her lower-`effort` idea remains a proposal until an eval exists, and the report's closing section can ask for a measurement budget or name the eval prerequisite.